Collecting events while reading a Claude API stream in C# requires an aggregator class that matches the client in use. For a stream from `client.Messages`, the C# SDK setup is:

```csharp
var aggregator = new MessageContentAggregator();
```

That class is not the one for beta streaming. A developer whose requests go through `client.Beta.Messages` and who wants to handle events while also keeping the final message collects them with `BetaMessageContentAggregator` instead.